Priya is building a note-taking service for a tutoring company. Her Linux program already gets into Zoom lessons as a participant, but it hears nothing, and she wants the sound of the call delivered to her code.

The meeting-bots guide in the partner-built Zoom plugin for Claude (in the anthropics/knowledge-work-plugins repository) captures audio through a delegate, a class whose methods the Zoom Meeting SDK calls when raw audio arrives. Priya subclasses `IZoomSDKAudioRawDataDelegate`, overrides its audio callbacks, and subscribes an instance of it. Timing matters: the guide subscribes after the bot has joined the meeting.

```cpp
class AudioRawDataDelegate : public IZoomSDKAudioRawDataDelegate {
public:
    void onMixedAudioRawDataReceived(AudioRawData *data) override { /* ... */ }
    void onOneWayAudioRawDataReceived(AudioRawData* data, uint32_t node_id) override { /* ... */ }
};

// Subscribe after joining meeting
auto* pRawDataHelper = GetAudioRawdataHelper();
pRawDataHelper->subscribe(new AudioRawDataDelegate());
```